# Option, setting, or policy: where configuration goes in the TypeScript Agent SDK

A value can reach a Claude Code session started by `query()` as a field of the `Options` object, as an ordinary setting, or as policy. Knowing the channel explains why a value does or doesn't take hold.

Output styles belong to settings. `outputStyle` is not an `Options` field, so it goes in a settings file or inside the inline `settings` object.

```typescript
// styleName: the name of the output style to activate
const options = {
  settings: { outputStyle: styleName },
  permissionMode: "default",
};
```

The permission mode can come from either place. `permissionMode` is a true option, and a `permissions.defaultMode` setting can also set the mode. A session starts in `default` when the option is absent and nothing else picks a mode.

Policy travels through `managedSettings`, which a host process uses to hand policy-tier settings to the session that it spawns. An administrator's deployment limits this channel. Where admin-deployed managed settings exist, the host's values are ignored unless `parentSettingsBehavior: 'merge'` is set in the admin's highest-priority managed source. They are never merged while a `policyHelper` provides managed settings, and anything merged goes through a restrictive-only filter.

One carve-out applies to hosts that set `CLAUDE_CODE_PROVIDER_MANAGED_BY_HOST`. For them, Claude Code takes three keys directly from the `managedSettings` payload. From v2.1.222 it takes the model configuration. From v2.1.246 it takes `modelPricing`, provided that no managed source sets it. From v2.1.247 it takes the `ENABLE_TOOL_SEARCH` env entry.